Skill and plugin scanning is a security check available on Enterprise plans in Claude, Claude Cowork, and Enterprise plugin marketplaces. It reviews third-party skills and plugins for malicious content when someone uploads or edits them. During a scan, the contents of the skill or plugin are processed in a secure, isolated environment. That environment is kept separate from the user's normal Claude sessions, so the review does not take place inside anyone's regular conversations.